**The WAF block check for Claude connectors**

The WAF block check rules out a web application firewall (WAF) stopping Claude's requests before they reach a Model Context Protocol (MCP) connector. It is the fourth step of the connector diagnostic checklist. Open the edge logs for your server and look for responses with status `403` or `429`. If needed, allowlist Anthropic's published egress IP range, which is the range that Anthropic's outbound requests come from. Anthropic lists its published ranges in the IP address reference.